**Q:** I've been through the user object in the Zoom Video SDK for Windows and can't find a path to `IZoomVideoSDKShareAction`. Am I right that it can only be had from a callback?

**A:** Yes. According to the singleton hierarchy guide in the Zoom plugin of Anthropic's knowledge-work-plugins repository, you cannot navigate to an `IZoomVideoSDKShareAction` via user objects. The object represents a specific share stream, and it is valid only within the callback context. The SDK hands it to the app as the third parameter of `onUserShareStatusChanged`, and the guide's example subscribes to and unsubscribes from the share inside that callback. This sets it apart from a video canvas, which is reached from an `IZoomVideoSDKUser` with `GetVideoCanvas()`.